**What `created_at` does and does not mean on a local session**

`created_at` on a Compliance API local session (Claude Enterprise, run on a user's machine) holds the UTC time of the earliest Claude API call still retained. It is not a permanent start time. The value moves forward as older calls pass the retention period, and for a session already underway when capture began for the organization, it marks the first captured call. Because it can shift, repeated walks of the list should deduplicate on `id`. That `id` is an opaque string, and its format might change without notice.